**Why don't my thread costs add up to the session cost?**

*I added up `list_cost` for every thread in a Claude Managed Agents session and the total doesn't match the session's. Is that a bug?*

No, that mismatch is expected. In Managed Agents (beta), every session thread has its own `usage` object with `list_cost` (consumption priced at public list rates) and `active_seconds`. Two things keep the thread costs from summing exactly: each thread's figures are rounded on their own, and they leave out the session's running-time cost. Treat the session-level `list_cost` as authoritative.

Field names depend on the SDK language. Java and PHP use `listCost` and `activeSeconds`. C# and Go use `Usage`, `ListCost` and `ActiveSeconds`.